**I set a low org spend limit in Claude, yet customer-billed calls keep going through. Bug?**

That's the expected behavior. With Linked billing, the beta feature that charges Claude API requests to a customer's own organization, the spend limits you set for your organization and its workspaces don't apply to customer-billed requests. Two customer-side limits do: the monthly spend cap that the customer set for your app, and the customer organization's monthly spend limit. When either is reached, the API refuses the request and never bills you instead. Don't confuse the limits you set with your usage tier's monthly spend cap, which does block these requests once your organization reaches it.